An on-call site reliability engineer spends an afternoon tracing why a live service broke and wonders whether any company has shortened that hunt with AI. Thomson Reuters reports one case. According to its CTO, Joel Hron, an internal error-remediation tool built on Claude turned a production issue from three hours of root cause analysis, the work of finding what caused a failure, into a four-minute fix. "The ability to get back to health within minutes versus hours is a material difference," he said. Hron pointed to the tool in Anthropic's July 8, 2026 article while discussing AI's return on investment, next to the traditional engineering measures he still tracks. The figures are his account of a tool Thomson Reuters uses internally.